**Meeting Minutes: Public Library Chat Desk on the Claude API**

**Item 1: What MCP is.** Dana had seen that the catalog vendor runs an MCP server and asked what that meant. Oren explained that MCP is short for Model Context Protocol, an open protocol that standardizes the way applications hand context to large language models. He used the USB-C comparison: a single kind of port through which AI models connect to many different data sources and tools.

**Item 2: Why it suits the chat desk.** The desk needs the catalog now and the events calendar later. Oren noted that MCP lets an AI system access outside resources in a standardized manner and hold context consistent from one interaction to the next.

**Item 3: Whether to write a client.** Lise had budgeted time for building an MCP client. Oren pointed to the MCP connector, a Claude API feature that reaches MCP servers straight from the Messages API, with no client to build. It gives the Claude API access to MCP-compatible tools and services, and tool calling is among the features it supports. Lise asked that the project plan record the connector as a beta feature.

**Item 4: Response speed.** Dana reminded the group that patrons will be waiting in a live chat. The group agreed to track latency, defined as the delay between submitting a prompt and receiving the model's output. A lower figure means a faster reply, which is crucial for chatbots and for other real-time or interactive uses.

**Actions**
- Oren will prototype a catalog lookup through the beta MCP connector.
- Lise will hold the client work until the prototype has been reviewed.
- Dana will log latency for each test conversation.